**Q: I assumed that once any thread ran out of budget, the whole session would show `budget_reached`. Mine shows `requires_action`. And can I even respond while it's capped?**

A pending ask outranks the budget cap. In a Claude Managed Agents (beta) multiagent session, when one thread is waiting on `requires_action` and another is paused at `budget_reached`, the session level reports `requires_action`.

You can respond, and the pending request still needs you to. Your answer is a settle event, one that resolves work already in progress, such as `user.tool_confirmation`, `user.tool_result` or `user.custom_tool_result`. The budget doesn't block those. While the session is at its budget, a settled result is recorded without triggering a new model request, so change or remove the budget to resume the work it paused.